**Q: I'd be nervous handing an entire study to an AI. I heard Biomni lets the scientist decide how hands-on to stay. Is that true?**

Yes. Biomni, the biomedical research agent that Stanford researchers built on Claude, is designed with what Anthropic's case study calls flexible autonomy. Scientists choose how much control they retain, along a range that goes from co-pilot mode at one end to fully automated execution at the other. The choice depends on the task and on the scientist's own preferences, so fully automated execution is one option among others. The case study says the Biomni team envisions AI agents as true research partners.